If bonding capacity is killing eight bids a week, that is a business decision worth raising rather than just a filter statistic. Recurring patterns like this explain why near-misses go to the owner once a week instead of every day. The owner also gets stage-by-stage counts and reasons for cuts, because trust in a filter depends on seeing what it threw away. Claude follows these instructions under the grant-rfp-writer skill in Anthropic's Small Business plugin.